Old pods can lose their connections if the `anthropic` value of the Helm chart's egress policy changes on a running Claude Enterprise MCP tunnel stack. To allow a forward proxy there, postpone that edit to a second egress policy change and list the proxy by `cidr` and `port`:

```yaml
networkPolicy:
  egress:
    mcpServers:
      - {cidr: 10.20.0.15/32, port: 3128}
```

For a new install, the proxy's port and IP ranges go directly into `networkPolicy.egress.anthropic`, as in `anthropic: {port: 3128, cidrs: [10.20.0.15/32]}`.